**I'm new to the Claude Agent SDK (TypeScript). I'd like my UI to show a little "compacting…" indicator. Which message do I watch for?**

Watch for `SDKStatusMessage`, the SDK's status update message. You recognize it by `type: "system"` together with `subtype: "status"`. Its `status` field takes one of two values, `"compacting"` or `null`.

```typescript
if (message.type === "system" && message.subtype === "status") {
  console.log(message.status);          // "compacting" or null
  console.log(message.compact_result);  // "success", "failed" or undefined
  console.log(message.compact_error);   // string or undefined
}
```

Three fields are optional: `compact_result`, which is either `"success"` or `"failed"`; `compact_error`, a string; and `permissionMode`, typed as `PermissionMode`. Each status message also has a `uuid` and a `session_id`.